Minutes before a bulletin, a radio station's weather-script writer logs `resumption_token_check_unavailable` while picking up a half-written forecast from `claude-sonnet-5`. The error handler matches on the `resumption_` prefix, assumes a bad request, and abandons the script.

The prefix misled the handler. In the Resumable Messages beta (header `resumption-2026-10-08`), this code arrives with a 529 error, not a 400. It belongs with the 5xx failures, whose fix is to send the resuming request again with the same resumption token. Only a 400 error with a `resumption_` code calls for a code-specific correction, so the handler should read the HTTP status as well as the code.

The resend follows the usual retry terms: if the API serves it, the API bills it, and server tools can run again.